Version drift is the concern behind one piece of advice for code that consumes the final report of a Zoom Probe SDK network diagnostic, meaning the result that `prober.startToDiagnose` resolves to. The advice reads: "Wrap final report fields behind adapter layer for version drift." It is a recommendation from the Zoom plugin in Anthropic's knowledge-work-plugins GitHub repository, and it appears among the notes to the example called Comprehensive Network Diagnostic Pattern.